# Reply to a product manager who asked for a savings estimate

You asked whether we can plan on a 38 percent cut in tokens after enabling programmatic tool calling on the Claude API. That feature lets Claude call our tools from a script in a code execution container (`code_execution_20260120` or later) instead of returning to the model for each call. I would not commit to a number yet, for these reasons.

The 38 percent figure is approximate and belongs to one test. Anthropic's internal evaluation, run on a production Claude model, used a project-management agent benchmark with 75 tools; billed input tokens fell by about that much and task accuracy held steady. The same evaluations included τ²-bench, covering airline, retail and telecom domains with one or two sequential tool calls per turn. Scores there did not move, and cost went up by roughly 8 percent. Sequential single-call workflows gain nothing.

Our requests carry 24 tool definitions. That places us in the group of production requests with 10 to 49 entries in the `tools` array, for which savings of 20 to 40 percent are typical. A typical range is no guarantee, because actual savings vary with workload shape.

The variation has a simple cause. We pay a small fixed overhead for container startup and script generation, and we recover it through fewer tool-result tokens and fewer model round trips. Conversations that offer little of either may not earn it back.

My proposal is to take a representative sample of our traffic, run it with `allowed_callers` set on the tools and again without it, and compare billed input tokens. We decide on a broad rollout after seeing that comparison.